Auditing a Claude workspace's rate limits can mean two things: seeing what was set on the workspace, or also seeing what it takes from the organization. One Rate Limits API endpoint in the Admin API answers both. A plain request lists overrides only, which suits checking provisioning automation. With `include_inherited=true`, the inherited organization values come back too. Both requests go to `/v1/organizations/workspaces/{workspace_id}/rate_limits`.